# Troubleshooting: a Claude Code plugin's skill isn't available

**Symptom.** You expect to run a skill from a plugin (a directory of components that Claude Code installs as one unit), but the session doesn't offer it.

**Background.** A plugin provides a runnable skill only when it is present at three layers. Check each in turn.

| Layer | What to check |
|---|---|
| Settings | Your settings list the marketplaces you have added and the plugins that are enabled. |
| Disk | `~/.claude/plugins/` contains what Claude Code has fetched and installed. |
| Session | Plugins load when Claude Code starts or when you reload plugins. |

**Cause 1: you installed it during the current session.** Since loading happens at startup or on a reload, reload plugins or start a new session.

**Cause 2: a teammate enabled it, but you never installed it.** Project scope enables a plugin for everyone in a repository by way of the committed `.claude/settings.json`. That does not put the plugin on your computer. Every collaborator has to install it on their own machine.

**Cause 3: you are in a cloud session.** Cloud sessions, including those in the browser at claude.ai/code, don't load the plugins in your local settings. A user-scope install carries over among three places on one computer: the terminal, the desktop app's local sessions and the VS Code extension. It does so because those three read the same settings files.

**Cause 4: the official marketplace was never added.** A marketplace is the catalog that lists plugins. Claude Code adds Anthropic's official one on your first interactive terminal session, but not when a managed policy blocks it, so either condition can explain its absence.